**Q: I read that the Microsoft 365 connector limits when you can pick "Always allow" for a tool. Does that hit my personal Live account too?**

It doesn't. "Always allow" is the tool permission that lets Claude use a tool without asking you first. The limits that Claude's Microsoft 365 connector places on that choice don't apply to personal Microsoft accounts, such as Live, Outlook.com, Hotmail, or MSN accounts, which can be connected on Free, Pro, Max, and Ultra plans.

Three other controls on write tools remain in force for a personal account: attribution, rate limits, and the attachment restriction. Keep in mind that once you choose Always allow for a tool, Claude uses it without checking with you.